**Where do turn limits, timeouts and tool permissions go for a `claude plugin eval` case?**

They go in the frontmatter of the case's `prompt.md`, the block between the `---` lines at the top of the file. A Claude Code plugin eval case sets `max_turns`, `timeout_seconds`, `model`, `tags`, and `allowed_tools` there. The text below the frontmatter is the prompt sent to Claude.

```markdown
---
max_turns: 10
allowed_tools: [Read, Glob, Grep, Skill]
---

Write me a commit message for this change: I renamed getUser to fetchUser and updated the three call sites.
```

Here the case may use the `Read`, `Glob`, `Grep`, and `Skill` tools, with a turn limit of 10. Plugin evals require Claude Code v2.1.269 or later.